A client service associate has fresh holdings for a household whose positions were saved on the firm's platform for last month's report. To keep things tidy, he would like today's numbers written over the old entry.

The fund-health rules in Anthropic's Claude for Financial Advisors plugin tell Claude not to do that. Claude is never to overwrite a saved portfolio that an earlier run's figures were read from, never to update it, and never to write today's holdings into it. The reason is that the saved portfolio is the record of what those earlier figures were computed against, and this includes its fund health, meaning the platform's health flags on the funds held and the fund ideas beside them. The instruction is to save a new portfolio instead. Today's holdings go into that new one, and the portfolio behind last month's report remains unchanged.